**Q: When Claude Code searches the web, do the raw results get dumped straight into its context? I'm worried about some shady page slipping it instructions.**

The raw results don't go straight in. Claude Code summarizes web search results rather than passing raw content directly into the context. This web search summarization is one of its built-in security features, and it targets the worry you describe: prompt injection, where instructions embedded in content the agent processes influence its actions. Summarizing reduces the risk of prompt injection from malicious web content. Treat that as a reduced risk rather than a removed one. Files and user input can also influence the agent's behavior, and defense in depth is still good practice.